In a planning meeting for a legacy rewrite, a release manager notices that three questions keep getting mixed together: what the new code should be, how anyone will know a change is right, and how a good change goes live.

Anthropic's guide "How to prepare for AI-driven code modernization projects" (September 23, 2026) gives each question its own term. The target is the tech stack and behavior that the modernized code must have. The certificate is the set of conditions that changes must meet to be considered correct in the target state. The promotion policy is the path by which certified changes get into production at the rate they are produced. The guide treats them as its first three steps, in that order, and the Claude Code workflow that later produces the changes is built around all three.